The ACME Travel example in anthropics/commerce-agents has two surfaces. Its storefront, for shoppers, quotes dated searches, lays a trip out day by day and books the nights that were planned. Its merchant portal shows the supplier's weekly occupancy calendar, stages rate moves that cover a window of dates, and applies those moves from the preview card.